**Q: Numbers are fine, but I'd like to hear from actual practitioners. What have lawyers themselves said about using Law&Company's SuperLawyer?**

Anthropic's case study quotes two users of the Claude-powered legal assistant. A partner attorney with 15 years of experience said, "Tasks that used to take 3 hours to 2 days now take minutes, allowing me to devote more time to high-priority tasks." A solo practitioner described a change in how cases get handled: "SuperLawyer enables the modularization of case handling—it's like how a single developer using Claude can be as effective as a team of 10 junior developers." The case study presents the impact on independent lawyers as even more dramatic than for others.